To get a new connect token into Kubernetes for a Helm-installed Claude Enterprise MCP tunnel where you store the token yourself, type it at a silent prompt and pipe it through stdin. The shell command below skips creation when the input is empty.

```bash
(
  printf 'Connect token: '; read -rs TOKEN; echo
  [ -n "$TOKEN" ] && printf %s "$TOKEN" |
    kubectl -n mcp-tunnel create secret generic "tunnel-connect-$(date +%Y%m%d%H%M)" \
      --from-file=connect-token=/dev/stdin
)
```

The result is a Secret named `tunnel-connect-` plus a timestamp, with the token under `connect-token`. Read the exact name from the `kubectl` output. The namespace shown assumes the install name `mcp-tunnel`.